Dana was just handed day-to-day responsibility for Claude in her company's Slack. She changed a workspace's default model without trouble, then tried to hand a channel's setup to a team lead and couldn't.

Dana is a Claude Tag admin, an Enterprise member whose custom role has the `Claude Tag Admin` permission. She can create and edit access bundles (packages of connections, repositories, domains, and plugins) and attach them to the organization, a workspace, or a channel. She can change workspace and channel settings such as instructions and the default model, use the switches that turn Claude Tag on or off for every channel, a workspace, or a channel, and set a scope's guest setting to `Restrict` or `Channel only`.

Managing channel managers, the people delegated a channel's setup, has an extra condition: her role must also set Identity & Access to `Can manage`.